**Worked Example: Four Questions About One Report, With Prompt Caching**

An analyst uses an application built on the Claude API to question a large annual report. Each request includes the full report, and prompt caching is enabled with its default lifetime of 5 minutes. Asking multiple questions about the same large document is one of the workflows that prompt caching suits best.

**Minute 0: the first question.** This initial request writes to the cache. Claude does all of its usual preprocessing before generating an answer: it tokenizes the prompt into smaller pieces, creates embeddings for each token, and adds context from the surrounding text. The results are stored in the cache instead of being thrown away. The cache behaves like a lookup table, with the message on one side and the work already done on it on the other.

**Minute 3: the second question.** The report appears again, so this follow-up request reads from the cache and reuses the stored work. The reuse also refreshes the 5-minute timer at no extra cost, so the cached content now lives until minute 8.

**Minute 7: the third question.** Seven minutes have passed since the original write, which is longer than the default lifetime. The content is still cached because of the refresh at minute 3. This request reads from the cache and moves the expiry to minute 12.

**Minute 20: the fourth question.** Thirteen minutes have gone by without a reuse, so the cached content has expired. Claude has no stored work to read for the report and preprocesses it again.